An invoice-coding tool wants each customer's Claude usage charged to that customer's own Claude organization. The first prototype packs all of the approval settings into a long browser link and sends the customer there directly.

Billing a customer this way is Linked billing, and in Claude Platform OAuth (beta) it requires a pushed authorization request, or PAR (RFC 9126). With a PAR, the tool's back end sends the authorization parameters to `auth.claude.com` and receives a `request_uri`, which the browser redirect then uses.

The back end posts to `https://auth.claude.com/v1/oauth/par`, with client authentication in the request body, before it sends the customer to the approval page at `https://auth.claude.com/oauth/authorize`. If the `request_uri` has expired or was already used, `auth.claude.com` shows an error page and doesn't redirect the browser. The tool then begins again with a new pushed authorization request.